When a turn in Claude Managed Agents stops and the session goes idle, one possible cause is a refusal, meaning that a safety classifier declined the request. A refused turn is over, and idle is the state that the session enters next. Seeing the session go idle is a reason to check how the turn ended before treating its work as done, since refusals lead to that state.